Orders and profit are the two figures tracked by small-shop-friendly scorecards in one Claude marketplace plugin for Big Cartel shops. Its listing also claims help with improving opt-in signup flows, launch pages, discounts, limited drops, checkout, shipping clarity, mobile navigation and product pages. The plugin making these claims is BigCartel Sales & CRO Skills - Automations.app.